A release manager named Tomás writes a weekly changelog for his team's plugin marketplace. For each plugin that was updated overnight, he needs the commit it pointed at before and the commit it points at now.

His marketplace uses the `bump-plugin-shas` action from `anthropics/claude-plugins-community`, which compares each external entry's pinned `sha` with its upstream target and updates stale entries that pass `claude plugin validate`. The action reports those updates in its `bumped` output, a JSON array whose objects have this shape:

```
{name, old_sha, new_sha}
```

Here `name` identifies the plugin, `old_sha` is the earlier pin, and `new_sha` is the commit it was moved to. Tomás can loop over the array and write one changelog line per object. Entries that failed validation are not updated in `marketplace.json`; the action skips them and lists them in the run summary.